The `title` parameter of Update Session (`POST /v1/sessions/{session_id}`), a beta Managed Agents endpoint of the Claude API, sets the session's human-readable title. It is optional and accepts a string or null. A string has a minimum length of 1 and a maximum length of 500 characters, so an empty string is outside the allowed range.

```json
{"title": "Order #1234 inquiry"}
```